**Example values files in the release archive**

`kubernetes/chart/examples/` is a folder inside the release archive of self-hosted Claude Managed Agents. It contains a complete Helm values file for each kind of Kubernetes cluster. One behavior to know before copying from it: the Amazon EKS example deletes a session's files after 7 idle days, whereas the chart's own default leaves age-based deletion of session volumes off.